Effort level is the setting in the Claude app that controls how much thinking Claude applies to a response. Raising it produces more thorough responses, and it comes with two costs. Each response takes longer to arrive, and each one uses more tokens. Because of the extra token use, a person chatting at higher effort reaches their usage limits faster than at lower effort.